In the retail demo of anthropics/commerce-agents, the analysis delegate runs by default on the main model and without the hosted code execution tool. Both defaults can be changed through environment variables that `retail/api/agent_config.py` reads. A different model for the delegate is named in `MERCHANT_ANALYSIS_MODEL`, which is otherwise unset. Mounting the code execution tool means switching `MERCHANT_ANALYSIS_CODE_EXECUTION` from its default of `0` to `1`:

```bash
MERCHANT_ANALYSIS_CODE_EXECUTION=1
```